**Separating project spend from chat and session spend**

A department head sees one combined number for `CC-4410` and asks how much of it came from claude.ai projects. The answer takes a small addition: among the rows for `CC-4410`, total those that have a project ID. Those rows appear once the Usage and Cost Analytics API report, already grouped by `tags.claude_apps[cost_code]`, is also grouped by `claude_project_id`. Grouping by `tags.claude_apps` has limits to check before adding a dimension, and the report is in beta for eligible Claude Enterprise organizations.